**We've called Claude models from production for a while, and a reviewer just asked whether the model string in our config is an alias or a pinned snapshot. I couldn't say. What should I read to get this straight?**

Read the "Model IDs and versioning" page in the Claude Platform documentation, which explains how Claude model IDs, aliases, and pinned snapshots work:

https://platform.claude.com/docs/en/about-claude/models/model-ids-and-versions

When you compare it with your config, note which platform you call, since the ID for one model can differ between platforms. Claude Opus 4.8, for example, is `claude-opus-4-8` on the Claude API, `anthropic.claude-opus-4-8` on Amazon Bedrock, and `global.anthropic.claude-opus-4-8` on Amazon Bedrock (bedrock-runtime). For the alias-or-snapshot question itself, "Model IDs and versioning" is the reference to share with your reviewer.